`client_tool_results` with an `"except"` filter is how a Messages API request on the Claude API tells the web fetch tool to ignore URLs returned by a client tool named `run_code`. That tool must stay defined in the same `tools` array:

```json
{
  "tools": [
    {
      "type": "web_fetch_20260318",
      "name": "web_fetch",
      "url_sources": {
        "client_tool_results": {
          "type": "except",
          "tools": [{ "type": "tool_reference", "name": "run_code" }]
        }
      }
    },
    {
      "name": "run_code",
      "description": "Run Python code and return its output",
      "input_schema": {
        "type": "object",
        "properties": { "code": { "type": "string" } },
        "required": ["code"]
      }
    }
  ]
}
```

Other client tools may echo Claude's text too. Excluding all of them takes `"client_tool_results": {"type": "none"}` instead.